An insurance company's claims team uses words like "open claim" and "reserve" inconsistently, and a business analyst has been asked to build a shared vocabulary, sorted into groups, with related entries connected and outdated ones removed.

The company runs Qlik Cloud, where glossary terms are among the governed assets that the Qlik listing in the Claude Marketplace lets users manage. Its Qlik MCP tools, which give Claude access to the Qlik Cloud tenant, include five for glossaries:

```
qlik_create_glossary
qlik_create_glossary_category
qlik_create_glossary_term
qlik_create_glossary_term_links
qlik_delete_glossary_term
```

Her steps line up with these names: `qlik_create_glossary` for the glossary itself, `qlik_create_glossary_category` for groups, `qlik_create_glossary_term` for each entry, `qlik_create_glossary_term_links` for links, and `qlik_delete_glossary_term` for terms to retire.